**Worked example: from features to a capabilities list in a Zoom App**

Suppose a team is planning an in-meeting app with the Zoom Apps SDK (`@zoom/appssdk`). The zoom-apps-sdk skill in the partner-built Zoom plugin for Claude (anthropics/knowledge-work-plugins repository) describes the common methods, so each planned feature can be matched to one.

| Planned feature | Method |
|---|---|
| Show the meeting's ID, topic and status | `getMeetingContext()` |
| Read the user's name, role and participant ID | `getUserContext()` |
| Find the current running context | `getRunningContext()` |
| List the participants | `getMeetingParticipants()` |
| Share the app screen with participants | `shareApp()` |
| Invite users to open the app | `sendAppInvitation()` |
| Open a link in an external browser | `openUrl({ url })` |
| Connect to other app instances | `connect()` |
| Send a message to connected instances | `postMessage()` |

Each method in the right-hand column then goes into the capabilities array, because the SDK makes available only the APIs listed in `config({ capabilities: [...] })`.

```javascript
import zoomSdk from '@zoom/appssdk';

const configResponse = await zoomSdk.config({
  capabilities: [
    'getMeetingContext',
    'getUserContext',
    'getRunningContext',
    'getMeetingParticipants',
    'shareApp',
    'sendAppInvitation',
    'openUrl',
    'connect',
    'postMessage'
  ],
  version: '0.16'
});
```

If the team forgot `'sendAppInvitation'`, the invitation call would throw an error, as a call to any unlisted API does. Event listeners fall under the same rule, so any listener added later has to be entered in the array as well. The two messaging methods work as a pair, since `postMessage()` delivers to connected instances and `connect()` is the method that makes the connection.